The user role carries tool output back to Claude, and all the results from one response travel in the same turn. A Go loop written by hand therefore gathers its `tool_result` blocks in a slice while it runs the tools, then appends a single message to the history once every call is done, provided the slice has something in it.

```go
messages = append(messages, anthropic.NewUserMessage(toolResults...))
```

Passing the slice like this is possible because the Go SDK's `NewUserMessage` is a variadic function.